A backend that needs to react when something happens in its Claude Managed Agents resources, for example when a session's status changes, can have the platform notify it. The backend provides an HTTPS endpoint, and notifications arrive there as events occur. This notification feature of Managed Agents is called webhooks.